A variant of a Claude-powered app that led an eval under the original grader may lose first place once the grader is corrected, or its advantage over the starting version may shrink until it is indistinguishable from noise. In both situations the improvement rounds so far were chasing a faulty signal. The hill-climbing response has two parts: lay out the grades in a before/after table, and propose a restart of the loop from baseline.